**Port forwarding for a dev server in a Claude Desktop SSH session**

Port forwarding is how you view a remote dev server during an SSH session in Claude Desktop. In an SSH session, Claude Code runs on a remote machine, such as a dev box or cloud VM, while you work on your own computer. To open that machine's dev server in your browser, forward the server's port to your computer.